A dean is planning a trip to another city and wants to know which past givers live there and how much they have given. At many schools that means filing a request and waiting. Anthropic's case study of Syracuse University describes a project aimed at this wait. At the time of writing it was soon to be released, and it gives deans access to donor reports in just minutes, filtered by geography and by giving history. It is one of the custom applications that the university's data and AI team built by connecting Claude to institutional data. The speed came after groundwork: the project took about three months of data preparation. The case study puts the earlier turnaround for donor queries at two weeks.